Can a spending cap be adjusted once an agent session is underway? In Claude Managed Agents, currently in beta, the answer depends on how the session was created. If the create request included a cap, the developer may later change it or take it off. If the request had none, there is no way to introduce one after the fact. The cap in question is the optional `budget` object, and creation is the only time to attach it.